Two pairing codes come back, instead of one, when a Slack Org Owner or Org Admin on Slack Enterprise Grid posts `@Claude connect`. Their prefixes show their reach: `workspace_` covers just the workspace where the message was posted, while the other covers the entire Grid. At `claude.ai/admin-settings/claude-tag`, the Claude Tag setup page for Team and Enterprise organizations, the right one to paste is the Grid-wide code that begins `enterprise_`.